Revoking credentials, suspending seats, and telling Anthropic are the three actions that a Specialized Access customer in Anthropic's Cyber Verification Program must document for cases where compromise or misuse of the grant is suspected. All three belong in the documented procedure. The rule that demands them is the Incident Procedure requirement for Specialized Access. It is treated as satisfied for a government entity whose FISMA Authority to Operate carries an annual independent Inspector General assessment against NIST SP 800-53, or that holds an equivalent under a national scheme.